**Q: I'm new to the Claude API. How do I send a PDF up from C#, and how do I find it again afterwards?**

Use the Files API, which stores the upload and gives you an ID for it. In the Anthropic C# SDK (12.41.0 or later, no beta header), call `client.Files.Upload` with a `FileUploadParams`:

```csharp
using System.IO;
using Anthropic;
using Anthropic.Core;
using Anthropic.Models.Files;

AnthropicClient client = new();

FileMetadata meta = await client.Files.Upload(new FileUploadParams
{
    File = new BinaryContent
    {
        Stream = File.OpenRead("doc.pdf"),
        FileName = "doc.pdf",
        ContentType = new("application/pdf"),
    },
});
```

The call returns a `FileMetadata` object describing the uploaded file. Its `ID` property, here `meta.ID`, is the identifier you use to refer to the file later, for example when attaching the PDF to a message.